**A Slack workspace that stays off despite Respond in channels**

A workspace turned off on its own isn't brought back by **Respond in channels**, the Team plan's single Claude Tag switch for Slack channels, and as long as the organization has only that switch the admin page offers no control to change it. The pages for that workspace and its channels keep their settings and show a notice beginning "These settings aren't applied while Claude Tag is turned off for this workspace or channel; the org-wide Enable Claude Tag setting doesn't override that."